**Worked example: rehearsing a slide deck after moving it to Claude**

Priya moves a launch project from standalone Claude Design (claude.ai/design) to Claude. It holds a slide deck, an animation page, embedded media, and a CLAUDE.md file of project rules.

In her computer's browser, she clicks the play icon at the top right and the deck fills the screen. There is no presenter view, and moved pages other than slide decks have no full-screen mode.

Her Loom video plays, because Google Drive, Vimeo, and Loom players can play on the page for people signed in to Claude who can open the video. Her YouTube embed doesn't play; as in most such cases, a link appears in its place and opens a new tab. Embedded Google Slides don't display either. Had her organization used the HIPAA-ready configuration, no video from another website would play on the page. A 20 MB uploaded clip moved with the project, being under the 32 MB limit. A logo linked from another website is missing, so she adds the picture to the project.

Before requesting edits, she asks Claude to read CLAUDE.md, which moved but isn't followed automatically. She names the page to change, knowing that an edit to a shared style or script file shows on every page sharing it.

For a handout she picks "All pages (.pdf)" in the Export menu and keeps the tab on screen until it finishes; "All pages (.png)" works the same way. On the animation page she clicks the download icon and chooses "Video (.mp4)," staying on the tab because the export pauses in the background. If her browser couldn't export video, she would try Chrome on a computer.